`mem.content_sha256`, taken from a previously read memory, is the value that goes into the `precondition` of a concurrency-safe update on a Claude Managed Agents memory store (public beta). A memory is one text file in the store, and the precondition keeps the write from clobbering a concurrent writer. A mismatch returns `409` `memory_precondition_failed_error`. The Python SDK call looks like this:

```python
client.beta.memory_stores.memories.update(
    mem.id,
    memory_store_id=store.id,
    content="CORRECTED: Always use 2-space indentation.",
    precondition={"type": "content_sha256", "content_sha256": mem.content_sha256},
)
```